An engineering manager at a logistics firm is deciding whether her team should sign up for notifications about how Claude.ai connects to their internal tools. Before adding another feed to the team's routine, she wants to know what the notices would contain.

The feed in question is the Announcements category in the Discussions of anthropics/claude-ai-mcp, the GitHub repository that acts as the communication hub for Model Context Protocol (MCP) integration in Claude.ai. Subscribers are notified of five kinds of news:

- Protocol changes, such as SSE deprecation and Streamable HTTP updates
- Session behavior changes
- New MCP capabilities
- Breaking changes and deprecations
- Security updates

SSE and Streamable HTTP fall under the protocol support that the repository covers. A team member subscribes by opening any message in the Announcements category and clicking **Subscribe**.